One employee has left the company; another is staying but should be signed out everywhere. In Claude Enterprise (claude.ai), the Admin API handles these with different requests. The departing person is removed from the organization with `DELETE /v1/organizations/users/{user_id}`. The colleague who stays remains a member when you send `POST /v1/organizations/users/{user_id}/sign_out`, an endpoint that is still in beta. As member `POST` and `DELETE` requests, both need the `write:members` scope.